**`ship`, `ship-local`, and `steward` as skill names in Claude Code**

The names `ship`, `ship-local`, and `steward` get special handling wherever `/ship` is available in Claude Code. A skill or command of yours with one of these names doesn't load there, and the bundled `/ship` or `/steward` runs instead. Bundled skills are the ones Claude Code includes. Ordinarily an enterprise, personal, or project skill replaces a same-named bundled skill, as a project `doctor` skill does with `/doctor`, but these three names don't follow that pattern where `/ship` is available.